`IMeetingRecordingCtrlEvent`, the Zoom Meeting SDK's recording event interface, includes several cloud recording callbacks, as the partner-built Zoom plugin's Windows guide shows. `onRequestCloudRecordingResponse` carries the response to a cloud recording permission request. `onStartCloudRecordingRequested` fires when the host receives a cloud recording request. `onCloudRecordingStorageFull` warns that cloud storage is full.

```cpp
virtual void onRequestCloudRecordingResponse(
    ZOOMSDK::RequestStartCloudRecordingStatus status
) override;

virtual void onStartCloudRecordingRequested(
    ZOOMSDK::IRequestStartCloudRecordingHandler* handler
) override;

virtual void onCloudRecordingStorageFull(time_t gracePeriodDate) override;
```